Over a weekend, Wen built a Model Context Protocol (MCP) library in a language few people use. She worries that an official rating scheme would either shut a hobby project out or lump it in with mature libraries.

The SDK tiering system proposed in SEP-1730, created on 2025-10-29, was designed with three levels, each for a different purpose. Tier 1 ensures that users have a well supported, fully featured SDK. Tier 2 provides a clear pathway for SDKs that are improving. Tier 3 allows experimentation without creating barriers to entry.

Wen's project fits Tier 3, the experimental level, which has no feature completeness guarantees, no stable release requirement and no timeline commitments for updates. The proposal noted that niche implementations may remain at this tier. SEP-1730 is now Final and kept as a historical record; the current MCP specification is authoritative.